Tool arguments and tool output in a local session transcript from the Claude Compliance API stop at 10000 bytes by default, with the cut placed on a code-point boundary. To see more, raise the cap on `GET /v1/compliance/apps/sessions/local/{local_session_id}/messages`. Sending `-1` asks for the server's ceiling of approximately 1 MiB, a bigger number is simply clamped to that ceiling, and `0` is invalid. The cap on each tool-use input is `tool_use_input_max_bytes`; the cap on each text item in a tool result is `tool_result_max_bytes`.

```
?tool_result_max_bytes=-1
```